**Brainlabs and the analytics API**

Brainlabs, a media agency whose employees authored roughly 400 Claude skills in four weeks, uses the analytics API to monitor that library. According to Anthropic's case study, the team looks at which skills are actually getting used inside chains of thought. Skills are custom extensions of Claude's capabilities. The stated aim is for the library to grow on the basis of evidence rather than enthusiasm.